**Q: I'm sketching the conversation loop for a support bot on the Claude API, and server-side fallback will be on. What does my loop need to account for?**

Plan for two things. Server-side fallback, set through the request's `fallbacks` field, lets another model take over a refused request. Your loop first has to read what the response holds once such a fallback has happened. That content is documented both with streaming and without streaming, so read the case that matches how your bot calls the API. Second, because a support chat continues, the loop has to know what to send back on the following turn. Anthropic's reference page "Server-side fallback responses" covers both the response contents and the next-turn question.